**We set one model name in a shared config for all Claude API traffic. Anything to check before routing Agent Skills requests through it?**

Confirm that the configured model supports the code execution tool. Agent Skills, such as the pre-built PowerPoint, Excel, Word and PDF document Skills, require code execution, so the `model` value in a Messages API request that uses them has to be one with that support. Anthropic's example requests for all four document types use `claude-opus-5-6` together with `max_tokens=16000`, which makes those values a known starting point in Python:

```python
model="claude-opus-5-6",
max_tokens=16000,
tools=[{"type": "code_execution_20260521", "name": "code_execution"}],
```

If your shared default is a different model, look it up among the models that support the code execution tool before you send Skills requests to it.